**Worked example: a TRES balance export**

A user of the TRES Finance plugin for Claude Code uploads a .xlsx file exported from TRES Finance and asks, "anything interesting?" That phrase is one of the triggers for the tres-report-analyzer skill, along with "what does this show", "any issues", and requests to analyze, summarize, review, check, audit, look at or walk through the report. An Excel upload with a mention of TRES, reconciliation, balances, transactions, cost basis, roll forward or ERP sync is also meant to trigger it.

The workbook's tabs are `By Asset`, `By Wallet`, `By Platform`, `By Position`, `Cost Basis` and `raw_data`. According to the skill, three reports share this layout, so the `raw_data` columns settle the type. Historical Balance columns (Time Capsule enabled) would indicate Historical Balance Format, and the absence of a Previous Amount column would indicate Asset Balances. This file has Previous Amount, which makes it Balance Trends.

Next comes the extraction script, `scripts/analyze_report.py`, which writes its metrics to a JSON file:

```bash
python /path/to/skill/scripts/analyze_report.py "/path/to/uploaded/file.xlsx" --output /path/to/output.json
```

If the script failed here, or did not yet support this report type, the skill would have Claude read the file with openpyxl and analyze it inline.

Balance Trends is a balance report, a group that also holds Asset Balances, Historical Balance Format, V2 and Archives. For all of them the skill examines total portfolio value, top holdings by fiat value, entries with zero or negative balances, and unverified tokens or missing prices. Because this file is Balance Trends, the skill adds one more check: the largest movers by absolute change.